**Monitoring a Claude Code cloud session**

A cloud session is a Claude Code session that runs on Anthropic-managed infrastructure by default and keeps going after you close the Claude Desktop app. Once you have started one from the Code tab, you can check back at any time to see its progress or steer Claude in a different direction. Desktop is not the only place to watch it: you can also monitor cloud sessions from claude.ai/code or from the Claude mobile app.